Dana, a nonprofit's program coordinator, has heard from IT that Claude can now build her board presentation, but she doesn't know where to begin. Her organization uses Claude Desktop on third-party (3P) 4.16336.0 or later, and an administrator has turned on Design and Slides, which are off by default.

Both features work in Unified Claude, which is on by default. On the home screen, Dana types a command in the message box, followed by what she wants to make. For a deck she uses `/slides`:

```
/slides a board update on our summer reading program
```

For a design, such as a wireframe, the command is `/design`:

```
/design a wireframe for a volunteer sign-up page
```

She can then edit the result directly in the artifact.